At a freight forwarding company, three lawyers share one inbox of carrier contracts, cargo dispute files and customs rule updates. The company's only developer has been asked for "something that reads all this first," and so far has built a script that copies the opening page of each file into a spreadsheet.

The job is legal summarization, and Claude on Claude Platform can do it. Claude can summarize legal documents, extract the key information from them and speed up legal research. Those abilities map onto the inbox directly: the carrier contracts are contract review, the dispute files are litigation prep, and the rule updates are regulatory work. Claude can streamline all three.

Before building, the developer should settle two things with the lawyers: which specific details each summary has to contain, and which success criteria will be used to judge the results.